# Review comments on a unified Claude measurement plan

An analyst at a Claude Enterprise organization on usage-based billing drafted this plan for a team moving to unified Claude, which combines chat and Claude Cowork:

> A. Before the move, export the spend report.
> B. After the move, compare chat and Cowork spend with the earlier figures.
> C. Use the Analytics API's usage and cost data to explain the group's chat and session mix.

**On A.** The spend report covers spend, requests, tokens, and models, which is one of three pieces. Add Analytics API activity data for daily conversations, uploaded files, created artifacts, and connector use. Then run a smart report on chat to capture the kinds of output and the spend attached to each. Together they form the starting picture. Smart reports are off by default, and they shouldn't be used to evaluate individual performance or make employment decisions.

**On B.** Name the new line. Once members have unified Claude, most of their chat and Cowork usage is reported as "Chat and Cowork unified", so the comparison must account for it. Counting and billing of usage don't change.

**On C.** Usage and cost data, which is in beta, gives the group's total on the unified line by member and day. For the mix, take activity data for those same members and days and split it into chat and sessions, where sessions means cloud sessions plus the Cowork desktop app. Finish with OpenTelemetry, which estimates the cost of each request in a cloud session. The output is the total, the split, and an estimate for the sessions within it.

**Missing step.** Ask the Primary Owner to enable the Analytics API and create the key, since only that role can.